**Exporting a file from Zoom Docs**

Exporting through the Zoom Docs API involves two endpoints, one that creates the export and one that reports its status. The creation call is a POST, and the status check is a GET whose path includes the export's ID:

```
POST https://api.zoom.us/v2/docs/exports
GET https://api.zoom.us/v2/docs/exports/{exportId}/status
```

In the endpoint inventory of the Zoom plugin from Anthropic's knowledge-work-plugins repository, creating the export has the operation ID `Createafileexport`, and checking on it has the operation ID `Getfileexportstatus`.